Authentication keeps failing between a fitness app's coaching agents and the company's model proxy, although the key is valid. The proxy's maintainers explain that it reads a header called `X-Proxy-Auth` and expects the word `Token` before the key.

A self-hosted Claude Managed Agents server using `inference.provider: gateway` sends the gateway credential in the `Authorization` header by default, preceded by `Bearer`. Two settings change this. `inference.credentials.send_as.header` names the request header that carries the credential, and `inference.credentials.send_as.scheme` is the word placed before the credential in that header.

One detail matters here: under any header other than `Authorization`, the default is no scheme. Changing only the header would send the bare key, so this proxy needs both settings:

```yaml
inference:
  credentials:
    send_as:
      header: X-Proxy-Auth
      scheme: Token
```

The environment variables are `CMA_INFERENCE__CREDENTIALS__SEND_AS__HEADER` and `CMA_INFERENCE__CREDENTIALS__SEND_AS__SCHEME`.